**The code execution environment as a data filter**

The code execution environment is where Claude's code runs under programmatic tool calling (PTC), the Claude API beta enabled with `advanced-tool-use-2025-11-20`. Tool output can be processed there without passing through the model's context window. In the Claude Cookbook example of November 24, 2025, `claude-sonnet-4-6` wrote Python that filtered and summed each employee's expense records in that environment. It counted an item only when its category was `'travel'` and its status was `'approved'`.

```python
travel_total = sum(
    expense['amount']
    for expense in expenses
    if expense['category'] == 'travel' and expense['status'] == 'approved'
)
```